Two conditions justify ending a turn in autonomous work: the task is complete, or progress depends on input only the user can supply. Session length and context length do not qualify. To hold Claude Fable 5.1 to this, a system prompt can have it inspect its final paragraph and, on finding a plan, analysis, question, list of next steps, or promise of unfinished work, carry that work out through tool calls, retrying after errors and collecting missing information itself. This check belongs to Anthropic's autonomy block.